After an administrator changes Claude Desktop's managed configuration in a way that needs a restart, users get 24 hours by default to continue working. That period can be stretched to as many as 336 hours, or set to `0` so that the restart is required immediately. The integer key that holds this number of hours is `relaunchEnforcementHours`. Claude Desktop has supported it since version 1.40609.0 and labels it "Configuration relaunch window".